The finance lead at an escape-room company asks a simple question about the new hint-giving feature: who runs it, and how is it billed? The developer has seen two ways to get Claude on AWS and also plans an autonomous game-master agent for next season.

The two offerings differ in their operator. Claude in Amazon Bedrock runs on AWS-managed infrastructure, with AWS-native authentication, billing and security boundaries, and serves the Messages API on the `bedrock-mantle` endpoint. Anthropic personnel have no access to its inference infrastructure. Claude Platform on AWS is the alternative that Anthropic operates, and its billing goes through AWS Marketplace.

For hints served from AWS-managed infrastructure, the developer picks Claude in Amazon Bedrock; for an Anthropic-operated service, Claude Platform on AWS. To run the game-master agent on Amazon Bedrock, the product is Claude Managed Agents for Amazon Bedrock.